Late in a support shift, Henrike reads a log line from her company's Zoom bot that reports a state of `5`. One colleague says the bot has stopped, and another says it is only paused.

Either could be right, because Zoom RTMS, which sends meeting media to a client, has two state enums with different numbering. The RTMS data types reference in the Zoom plugin for Claude (anthropics/knowledge-work-plugins) lists them as follows:

```
    RTMS_SESSION_STATE   RTMS_STREAM_STATE
0   INACTIVE (default)   INACTIVE (default)
1   INITIALIZE           ACTIVE (streaming)
2   STARTED              INTERRUPTED (connection problem)
3   PAUSED               TERMINATING
4   RESUMED              TERMINATED
5   STOPPED              PAUSED
6   -                    RESUMED
```

A session state of 5 is `STOPPED`, while a stream state of 5 is `PAUSED`. Henrike has to find out which kind of message carried the number: `SESSION_STATE_UPDATE` (message type 9) announces a session change, and `STREAM_STATE_UPDATE` (message type 8) announces a stream change.